**How many times a TypeScript Agent SDK session retries the API**

Ten retries is the default maximum for API requests in the TypeScript Agent SDK, and fifteen is the ceiling unless `CLAUDE_CODE_RETRY_WATCHDOG` is set on Claude Code v2.1.199 or later. The header timeout is not shared among attempts, because each retry gets its own `API_TIMEOUT_MS` window. To change the retry count, set `CLAUDE_CODE_MAX_RETRIES` in the `env` option of `query()`, which the Claude Code subprocess reads.

```typescript
options: {
  env: {
    ...process.env,
    API_TIMEOUT_MS: "120000",
    CLAUDE_CODE_MAX_RETRIES: "2",
  },
}
```